**How much code does a custom run layout need?**

Typically a few dozen lines are enough to show a differently shaped eval run directory in the full hill-climb viewer, `build-report.mjs`. The code converts raw content blocks into `Turn[]`, derives `RepResult.perf` from `usage`, and states which metrics exist. In the claude-api skill's `/claude-api hillclimb` workflow this piece of code is called an adapter. It is written to the skill's report schema, and `render()` receives it directly.